The TouchDesigner plugin for Claude carries a warning in its marketplace listing about how much access it grants. According to the listing, Claude gets full control of the project that the user allows. Claude writes Python and runs it inside TouchDesigner on the user's computer. That code is not limited to the project: it can reach the user's files, the network and other programs.